An orchard's harvest-report service, written in Java, needs one object that its report methods can share for calling Claude. The developer finds two similarly named classes in the Anthropic Java SDK and can't tell which belongs in the field declaration.

Each class has its own job. `AnthropicClient`, from the package `com.anthropic.client`, is the type of the variable. `AnthropicOkHttpClient`, from `com.anthropic.client.okhttp`, is what creates the client. Both imports are therefore needed:

```java
import com.anthropic.client.AnthropicClient;
import com.anthropic.client.okhttp.AnthropicOkHttpClient;

AnthropicClient client = AnthropicOkHttpClient.fromEnv();
```

Creation takes one of two forms. `AnthropicOkHttpClient.fromEnv()` is the default and resolves credentials from the environment. `AnthropicOkHttpClient.builder()...build()` accepts settings such as `.apiKey(...)` or `.putHeader(...)` before the final `.build()`. In both forms the result is assigned to an `AnthropicClient` variable.